A team running a recipe-recommendation app sees its Claude API bill double in a quarter, and the lead developer wants to start cutting at once. The `/claude-api cost-optimize` workflow holds off on sizing any change until its Step 0 has settled three things:

1. **Scope**: which code that calls the Claude API is under review, which distinct workloads it contains, and which platform it targets.
2. **Quality bar**: the eval, test suite or outcome checks that show whether recommendations are still good.
3. **Baseline cost per task**: what one completed task costs today.

All three appear at the top of the report. The answers come from the developer's request and the repository where possible, and from the developer otherwise. The baseline value does not have to exist yet: it may read "pending Step 1" until the next step of the workflow supplies the number.